**Old instructions that cost more or do nothing on Claude Fable 5.2**

In Anthropic's testing, some instructions and interventions built for earlier models raised cost on Claude Fable 5.2, caused side effects, or stopped having any effect. They can be hiding in memory files and notes, in skills and agent files, in harness text, or in the system prompt. Once `effort` has been set, go through each of those and either remove or test what you find. This review of prompts and harnesses is the second migration step.